No client is served by the standalone proxy of Anthropic's Sandbox Runtime (srt) until its decider, the host's process that rules on each request, has sent a hello. Losing the decider later stops the proxy, whether the stream ends or breaks the protocol. A failed listener or the end of the lifeline, the pipe that the host holds, also causes an exit. These rules set when `srt-proxy` starts serving and when it stops.